Before `supplier: azure` becomes something you depend on, test it. This credential supplier gets Microsoft Entra ID tokens for a model gateway, and they're issued to the Azure identity of the self-hosted Claude Managed Agents server. The test is to run a turn through your gateway. Run it under the identity that your servers will use, and not under some other one.